**Starting value for `task_budget.total`**

`task_budget.total` is the number of tokens Claude can spend across an agentic loop under the task budgets feature of the Messages API (beta, supported models such as Claude Opus 5.6, header `task-budgets-2026-03-13`). The recommended first value is the 99th percentile of per-task token spend, measured on representative tasks run without a budget. After setting it, check how Claude's behavior changes and move the budget up or down accordingly.